An engineering manager doubts that relocating one line of date text in a prompt deserves a ticket, and asks her team for numbers.

The Claude Cookbook guide "Cost Optimization on the Claude API", published August 9, 2026, measured this change for prompt caching, the feature that lets Claude reuse an already-processed prefix. Its insurance-claims example made two calls with a cached system prompt and tool schemas of about 13K tokens. With a timestamp at the top of the system prompt, both calls wrote 12,995 tokens to cache and cost $0.1712 in total. With the timestamp moved into the user turn, the first call wrote 12,969 tokens and the second read those 12,969 tokens from cache. The total was $0.0966, which was 44% cheaper.

Those figures came from one recorded run. Model outputs are nondeterministic, so her team's results may differ.